To learn whether an update to a vault credential on Claude's API platform touched its "auth" setting, or its "display_name" or "metadata", read the setting names in the optional `updated_fields` array. That array cannot reveal what the settings were changed to, because no values are stored with the activity. The record, returned by the Compliance API's `GET /v1/compliance/activities`, points to the credential through `credential_id` and its vault through `vault_id`, and its type is `platform_vault_credential_updated`.